**Does Zingage keep its own database and sync it back to our medical record system?**

It doesn't use a synchronization layer. According to Anthropic's case study, Zingage, the Claude-powered home care platform, operates inside the agency's electronic medical record (EMR). There it reads caregiver profiles, writes shift notes, updates schedules, and posts visit documentation, directly in the systems agencies already use. Since every action happens natively in the EMR, each one is immediately visible to the agency's existing workflows and audit systems, and there is no sync step to introduce errors or delays.